**Short lemma, used once. Keep it separate or fold it in, according to the math-olympiad skill?**

Fold it in. The presentation guide of Anthropic's math-olympiad skill, `presentation_prompts.md`, has a name for this: an "orphan lemma", meaning one that is stated, proved, cited once and three lines long. The presentation agent, which rewrites a verified proof for readability, is told to inline it, placing the argument at the point where it is used. The guide's prompt also says when a lemma should stay standalone: if it is used twice, or if its statement alone clarifies the structure of the proof.